`files.create`, `files.delete` and `files.list` are IAM permissions for Files routes on Claude Models on Google Cloud (Anthropic managed). `files.create` authorizes `POST /v1/files` and `files.delete` authorizes `DELETE /v1/files/{file_id}`; among predefined roles, these two belong only to Admin (`roles/claude.admin`) and User (`roles/claude.user`). `files.list` authorizes `GET /v1/files` and is held by Viewer (`roles/claude.viewer`) in addition to the other two roles.